**Q: We're a customer-managed encryption keys org. Forced tool choice errors out on Claude Fable 5.2, so I was going to switch to JSON outputs. Good plan?**

That route is closed for you. Structured outputs, which cover both JSON outputs and strict tool use (`strict: true` on a tool), aren't available for Claude Fable 5.2 in an organization with customer-managed encryption keys.

What works is this setup:

1. Set `tool_choice` to `{type: "auto"}`.
2. Write an explicit instruction that names the tool you want called.
3. Leave `strict` out of the tool definition.
4. Validate the tool input in your own code before acting on it.

The last step replaces the schema match that strict tool use would otherwise provide, so check each tool call's input against your schema.